**Editing tool results in the Python tool runner: a textbook passage**

Anthropic's Python SDK includes a beta helper called the tool runner, which executes tools when Claude requests them and sends their output back. That output travels as a *tool result*, and your code may change it before Claude receives it. There are two common reasons to do so. One is to transform what the tool produced. The other is to attach metadata such as `cache_control`, which enables prompt caching on the tool result.

The edit has three stages: obtain the result, change it, and hand it back.

```python
client = anthropic.Anthropic()
runner = client.beta.messages.tool_runner(
    model="claude-opus-5-6",
    max_tokens=1024,
    tools=[search_documents],  # defined with @beta_tool
    messages=[{"role": "user", "content": "Find our notes on tide tables"}],
)

for message in runner:
    tool_response = None
    if message.stop_reason == "tool_use":
        tool_response = runner.generate_tool_call_response()

    if tool_response is not None:
        for block in tool_response["content"]:
            if block["type"] == "tool_result":
                block["cache_control"] = {"type": "ephemeral"}
        runner.append_messages(message, tool_response)
```

`generate_tool_call_response()` yields a dict of the form `{"role": "user", "content": [...]}`. It is called only on turns that stopped with `tool_use`, and the `None` test keeps every other turn away from the editing code. Within the content list, the marker goes on the blocks typed `tool_result`.

The final line takes two arguments, the assistant message and the edited response. Making this call is what prevents the Python runner from appending the original result. TypeScript works differently: its runner appends the assistant message and the mutated tool response without any `pushMessages` call.

The technique is not available everywhere. The C# runner does not currently support modifying tool results, and the Go runner has no hook for the outer `tool_result` block.